# Capacity errors on the Claude API: your share and everyone's load

Two status codes tell a Claude API client that capacity is the obstacle, and they differ in whose traffic is responsible. A 429 with the type `rate_limit_error` is about the calling organization: it has hit a rate limit, reached its usage tier's monthly spend cap, or reached a spend limit on the Claude Code workspace. A 529 with the type `overloaded_error` is about the service. The API is temporarily overloaded, and heavy traffic from all users combined can bring that about.

The 429 family has members that behave differently. Ramp limits react to how fast usage grows, so a steep jump in traffic can draw a 429 from an organization that is still below its rate limits. The monthly spend cap of a usage tier yields a 429 that arrives without a `retry-after` header, and every repeat of the request fails until access resumes. A program separates that case from a normal rate limit by inspecting the error code.

Structured outputs show the same split between an organization's share and the state of the API. The API compiles the JSON output schemas that requests send, and each organization has a share of the time spent compiling. Exhausting that share produces a 429 whose error code is `schema_compilation_rate_limit_exceeded`, and the remedies are to try again later or to send fewer different schemas. When the API itself is unable to compile the schema at that moment, the response can be a 529, and the remedy is to try again later.